**Q: I'm new to Claude Code and just wrote my first custom subagent. I didn't specify a model anywhere. What is it actually running on?**

A subagent, meaning a specialized assistant that works in its own context window, uses by default the same model as the conversation that starts it. If your session is on Opus, the subagent you defined is on Opus too, unless something else sets a model, such as a model Claude passes at launch or the `CLAUDE_CODE_SUBAGENT_MODEL` environment variable.

To pick the model yourself, add a `model` field to the frontmatter of the subagent's definition:

```yaml
---
name: code-reviewer
description: Reviews changed code
model: sonnet
---
```